**`forceLoginOrgUUID` and unlisted claude.ai organizations**

`forceLoginOrgUUID` names the organizations that Claude Code accepts for claude.ai logins. A claude.ai login to any other organization produces an error. The check also covers a login already in use on the machine: Claude Code exits at startup if the claude.ai credential in use belongs to an organization that isn't listed. To keep such a login working, write the setting as an array and add that login's organization to it.

```json
{
  "forceLoginOrgUUID": [
    "xxxxxxxx-xxxx-xxxx-xxxx-xxxxxxxxxxxx",
    "yyyyyyyy-yyyy-yyyy-yyyy-yyyyyyyyyyyy"
  ]
}
```